**Q: I'm a bit nervous about this. If I ask Claude to invoice a client through the retiring QuickBooks connector, doesn't it just fire the thing off straight away?**

No. The listing for "[Retiring] Intuit QuickBooks" says these actions come "always with a clear preview and your confirmation before anything is sent." Within that arrangement, the connector can create, update, send, duplicate and schedule both invoices and estimates. It can also add customers and products, and it can generate and send payment links and reminders. The connector is scheduled to stop working in January 2027, with "Intuit QuickBooks" named as the replacement for using QuickBooks in Claude.